Estimating the cost of cached input starts with identifying the model, because three different rates exist. Claude Opus 5.6 and 5.5 and Claude Sonnet 5.6 and 5.5 bill 5% of base input price, Claude Fable 5.2 and 5.1 and Claude Mythos 5.2 and 5.1 bill 2.5%, and remaining models bill 10%. On Claude Mythos 5.1, 2.5% of $10 gives $0.25 per million tokens as the prompt cache read price.